# How to run a Claude Code plugin while you're writing it

A plugin under development runs in Claude Code without any marketplace. You load it straight from disk or from a URL.

**1. Decide how long it should stay loaded.** `--plugin-dir` loads a directory or `.zip` archive for one session, and `--plugin-url` fetches a `.zip` archive from a URL for one session. To have a plugin load across sessions, `claude plugin init` scaffolds one under `~/.claude/skills/`. It loads from there unless your administrator has blocked skills-directory plugins.

**2. Start a session with the plugin.** From your shell, give `--plugin-dir` either the plugin's root directory or a `.zip` of it. One use of the flag per plugin lets you load several, and you can mix the two formats:

```bash
claude --plugin-dir ./my-first-plugin --plugin-dir ./other-plugin.zip
```

**3. Use the environment when flags are out of reach.** Besides disk and URL, there is a third single-session method for cases where you can't add a flag. List absolute paths in the `CLAUDE_CODE_PLUGIN_DIRS` environment variable, which requires Claude Code v2.1.280 or later. Project and local settings can't set this variable. Managed settings can turn off both the variable and `--plugin-dir`.

**4. Edit, then reload.** When you change the plugin's files while the session is open, load the changes with this command inside Claude Code:

```text
/reload-plugins
```

Repeat step 4 after each round of edits.